For counterfeit removal or a trademark or copyright takedown on Amazon, the reporting route is Amazon Brand Registry. On eBay it is VeRO, the Verified Rights Owner program; on Alibaba, the IP Protection Platform (IPP). Etsy takes trademark, copyright and patent forms through its IP Infringement reporting, TikTok Shop has IP Protection, and Shopify has DMCA / trademark reporting. This list of six programs is given in the ip-legal plugin's `cease-desist` skill, published in Anthropic's claude-for-legal repository, as parallel tracks to a cease-and-desist letter.